`/.well-known/oauth-protected-resource` is served by your MCP server and identifies its authorization server. When OAuth is routed through an MCP tunnel on Claude Platform (research preview), the response should reference the tunnel hostname:

```json
{
  "resource": "https://mcp.<tunnel-domain>",
  "authorization_servers": ["https://auth.<tunnel-domain>"]
}
```

Here `mcp` and `auth` match the proxy route names for the MCP server and the authorization server.